**Got paged: `axt-verify` reports a wall of verification failures, and we skipped the last upgrade. Should I wipe the state file and start over?**

Keep the `--state` file and upgrade. If your Access Transparency transparency log (beta) has started writing a leaf version, or entry format, that your release cannot rebuild, this is the expected symptom. Every event with a leaf of that version is reported as a verification failure, and the exit status is `1`. It happens even to events that have none of the version's optional fields. Leaves of versions that your release does rebuild keep verifying.

Run a release that rebuilds the new version (`v0.2.0` or later for `0x02`) on that same state file. Failures caused by the version gap clear, and the append-only check picks up where your last run ended.